**Making prompts findable regardless of the target repo**

So that a deployment of the long-horizon coding agent demo works even when the target repo has no prompts, the agent subprocess is pointed at `/app`, where the Docker image holds them. LEARNINGS.md in anthropics/riv2025-long-horizon-coding-agent-demo (archived) lists a root fix as outstanding, in one of two forms: `claude_code.py` defaulting to `/app` instead of its working directory, or `bedrock_entrypoint.py` always setting `PROJECT_ROOT` explicitly. The change that was applied is one line in the env setup block of `run_agent_background()` in `bedrock_entrypoint.py`:

```python
env['PROJECT_ROOT'] = '/app'
```